**Did forced tool use come back in the 5.2 release?**

*We removed forced tool calls when we moved to Claude Fable 5.1. A colleague thinks Claude Fable 5.2 allows them again and wants to restore the old code.*

Leave it removed. The restriction carries over unchanged from Claude Fable 5.1 to both Claude Fable 5.2 and Claude Mythos 5.2. The tool choice setting in a Messages API request behaves like this on the two models:

| Value | Result |
|---|---|
| `{type: "auto"}` | Supported, and the default |
| `{type: "none"}` | Supported |
| `{type: "any"}` | 400 error |
| `{type: "tool", name: "..."}` | 400 error |

The last two values are the ones that force a tool call, so restoring the old code would make those requests fail.